**Structure of the materials intake in `/law-student:cold-start-interview`**

The materials intake of `/law-student:cold-start-interview`, in Anthropic's claude-for-legal law-student plugin, opens with one request, made once, to paste or link anything the student has. Claude is then told to walk four categories. Outlines covers past outlines, flashcard decks and outlining style. Graded work covers graded essays, old papers and graded midterms or practice exams. Exam prep materials covers old exams, syllabi, casebooks, MBE (Multistate Bar Examination) sets with explanations and bar prep outlines. Class specifics covers what a professor emphasizes and trusted study group outputs.